The owner of an event-lighting crew hands company cards to technicians who buy cables, fuel and parking on the road. At month end he suspects that some of those purchases were never assigned to an account in the books, or were assigned to the wrong one.

The month-end-prep skill in Anthropic's small-business plugin lists two sources for this: Ramp and Expensify. It uses them for card and expense detail, which in the skill's words "closes the gap between what was spent and what was coded." Spent is what the card or expense record shows, and coded is how the ledger recorded it. The mapping for both tools is in `reference/v2_sources.md`. Adding either one leaves the close sequence and the close packet unchanged, and the owner still makes any fixes in the ledger, because the skill only surfaces flags.